# Reply to a colleague: repeating one WIF setup in three organizations

Hi Marta,

You asked whether we have to click through the Claude Console three times to give our three organizations the same Workload Identity Federation (WIF) configuration. Mostly we don't. Reproducing configuration across organizations is one of the cases that the Admin API is meant for, along with keeping it in infrastructure as code and provisioning it from CI.

The API covers service accounts, federation issuers and federation rules. All three live under `/v1/organizations`, the prefix that the other Admin API endpoints use.

One step stays manual, and it happens once in each organization. Our automation needs a federation rule with `oauth_scope: org:admin`, pointing at a service account whose `organization_role` is `admin`. Granting that level of access is a deliberate human action, so automation can't bootstrap it. Plan on three short Console visits, each like this:

1. Open the Workload identity page at `platform.claude.com/keys/workload-identity`.
2. Select **Connect workload** and describe the automation workload, for example the GitHub Actions workflow in our infrastructure repository. Match one exact workload identity, not a broad pattern.
3. Under **Advanced rule options**, set the OAuth scope to `org:admin`.
4. Finish with the target. The wizard either creates the new service account with the Admin organization role or asks you to pick an existing admin service account.

After that, the single trusted workload behind the rule can manage the organization's federation issuers and every workspace-scoped federation rule through the API. Those definitions can sit in the repository and be applied by the pipeline, and the three `org:admin` rules are the pieces we create by hand.

Best,
Jonas